Only someone with admin access to the GitHub repository can configure the push webhook for a plugin submitted to Anthropic's directory. The setup can wait: in the developer portal at claude.ai/directory/manage, the plugin's entry in **Submissions** has a **Settings** tab where **Updates** offers **Set up**. Right after submitting with **GitHub push webhook** kept, the **Plugin submitted for review** page offers the same task as **Set up push updates**.